**Q: Who can use Scribe MCP?**

Scribe MCP is available to Scribe customers on Optimize, or on Capture (Enterprise Grid / Global). That condition comes from its Claude marketplace listing at claude.com/marketplace/plugins/scribemcp, where Scribe MCP is presented as a way to connect Claude to work optimization insights, mapped workflows and Scribe guides. Two routes qualify. One is being a Scribe customer on Optimize, which the listing names without any further qualifier. The other is being on Capture, which the listing qualifies with "(Enterprise Grid / Global)". For an eligible customer, authentication uses OAuth, and Claude sees only the teams, documents and workflows visible to that user in Scribe.